**I ran the Claude Science desktop app on my personal Max subscription. Since I used it for research, I figured the Commercial Terms applied to me. Right?**

No, the agreement followed your plan. Pro and Max users of the Claude Science desktop app were subject to Anthropic's Consumer Terms of Service, found at anthropic.com/legal/consumer-terms. The Commercial Terms were the agreement for Team and Enterprise users. With a Max subscription, you were under the Consumer Terms of Service. That standalone app is now closed, with access for Pro and Max having ended on December 16, 2026, and Claude Science has moved into Claude.